**On-call runbook: domain entry changes that must move to claude.ai**

*Scope: automation that edits a Bundle's domain entries (the allow and block entries for hosts) through the Claude Tag API, a beta for Claude Enterprise organizations, sent with `anthropic-beta: experimental-claude-tag-2026-10-21`.*

**Step 1. Read `error.details.error_code` on the `400` response.** Two codes point to an entry that the API can't alter.

**Step 2. If the code is `domain_read_only`:** the message reads "the Bundle Domain is read-only". The job attempted an update or a delete on a read-only entry. Open claude.ai and edit or remove the entry there.

**Step 3. If the code is `credential_host_restricted`:** check how the message begins. For a domain entry request it looks like this:

```text
match.hosts: a network rule of the organization that this API cannot change blocks requests to a host
```

The job tried to allow a host, and the organization blocks that host with an entry that is out of the API's reach. The blocking entry might be read-only, or it might belong to a Bundle that the API can't change. Pick one of two remedies:

- Take the host out of the request.
- Change the block entry in claude.ai.

A message that begins with `allowed_hosts` or `auth.token_endpoint` comes from a credential request and has a separate procedure.

**Step 4. If claude.ai doesn't list the entry:** in both cases, the next contact is your Anthropic account team.

**Step 5. Keep the request ID.** Copy the `request_id` from the body of the failed response into the incident notes, and quote it whenever you contact support about the request.